**What a Messages request needs in order to use Skills**

To have Claude use Skills, the packages of instructions, code and resources behind tasks such as document generation, a Messages request needs code execution turned on and a container specified. The CLAUDE.md of the Skills cookbook in anthropics/claude-cookbooks treats neither as optional. It names the mandatory tool `code_execution_20250825` and the mandatory parameter `container`. It also places the request in the beta namespace of the client, so the method to call is `client.beta.messages.create()`.